A backend developer at a media startup, Aiko, works entirely inside a Google Cloud project and needs to save a token that authenticates against an MCP server. She knows the short path from the Claude API but not where her project belongs. On Google Cloud (Anthropic managed), a vault credential in the Managed Agents beta is created with a POST request to:

```bash
https://claude.googleapis.com/v1/projects/$ANTHROPIC_GOOGLE_CLOUD_PROJECT/locations/global/workspaces/$ANTHROPIC_GOOGLE_CLOUD_WORKSPACE_ID/invoke/v1/vaults/$VAULT_ID/credentials
```

The host is `claude.googleapis.com`. The project ID follows `/v1/projects/`, then comes `/locations/global`, and the workspace ID follows `/workspaces/`. After those sits `/invoke`, and then the regular API path, `/v1/vaults/$VAULT_ID/credentials`, where `VAULT_ID` identifies the vault that will hold the credential.

Aiko fills in three variables: project, workspace and vault. Because the workspace is in the path, the Google Cloud example sends no `anthropic-workspace-id` header.